`InMemorySpanExporter` collects OpenTelemetry spans in a buffer inside your process, which makes it useful for inspecting what the `anthropic` Python SDK emits for Claude requests. Attach it to the tracer provider through a `SimpleSpanProcessor`. Its `get_finished_spans()` method returns the collected spans and `clear()` empties the buffer. The same provider can also hold an OTLP exporter, so the spans reach your backend as well. SDK spans are in beta, and their names and attributes can change between versions.

```python
from opentelemetry.sdk.trace.export import SimpleSpanProcessor
from opentelemetry.sdk.trace.export.in_memory_span_exporter import InMemorySpanExporter

memory_exporter = InMemorySpanExporter()
provider.add_span_processor(SimpleSpanProcessor(memory_exporter))  # provider is your TracerProvider

spans = memory_exporter.get_finished_spans()
memory_exporter.clear()
```